**Activation stage (Agent Skills)**

Activation is the second stage of progressive disclosure, the three-stage process that AI agents use to load Agent Skills. It is triggered when a task matches a skill's description. The agent then reads the full instructions from that skill's `SKILL.md` file into context. Discovery comes before activation, and execution follows it.